**Q: What are "executor" and "advisor" models in Claude Platform? I saw the terms in a design review and nodded along.**

They are the two roles in the advisor tool. The executor is a faster model that does the generating. The advisor is a more capable model that the executor can consult. The consultation happens mid-generation, while the executor is still producing its response, and what it gets back is a plan or a course correction.

As an example, an executor starting a multi-file refactor could ask the advisor for a plan, or consult it partway through for a correction to its approach. The faster model keeps doing the work, with input from the stronger one.